Supermetrics Marketing Analytics, a plugin in the Claude marketplace, names these platforms as supported in its listing: Google Ads, Facebook Ads (Meta Ads), Google Analytics, Instagram, TikTok, YouTube, LinkedIn, Shopify, Google Business Profile, Google Search Console, Amazon Ads, Microsoft Advertising (Bing), Pinterest, Snapchat, Klaviyo, HubSpot and Salesforce. These named platforms are only part of the 200+ that the listing claims.